**How access to Bypass permissions depends on your plan**

Whether Claude Code may skip most permission prompts in the Claude Desktop Code tab is decided by organization policy on Team and Enterprise plans. Users on Pro, Max, or Ultra make the decision themselves by opening **Settings > Code** or **Settings > Claude Code** and turning on "Allow bypass permissions mode". Having done so, they should run Bypass permissions mode nowhere except a sandboxed container or a VM.